**Hey all, our support bot on Claude in Microsoft Foundry is built on message threads, and some chats run really long. I wanted a "summarize now" button for agents. Doable?**

Not through on-demand compaction. That beta feature (header `compact-2026-09-04`), where your application sends the `compaction` parameter and Claude returns a summary block, is not available with message threads.

What a thread does accept on Claude in Microsoft Foundry is one form of threshold compaction, meaning compaction at a token threshold instead of at a moment your code picks. The same holds on the Claude API and on Claude Platform on AWS. A button that triggers an on-demand summary would need conversations that aren't run as message threads.